The Claude Academy collection "Claude for small business" opens with a "Start here" group of three resources. The first is "AI Fluency for small businesses", the second is "How to install and use the Claude for Small Business plugin", and the third is "Using Claude for your small business". Together they cover AI collaboration skills, setup of the plugin, and a walkthrough of three of the plugin's workflows.